A paralegal preparing a handoff to outside patent counsel wants the same details on file for every patent that might block a new surgical stapler. The fto-triage skill in the ip-legal plugin of Anthropic's claude-for-legal repository, which does first-pass freedom-to-operate review, has Claude capture these items for each relevant patent found or supplied:

- Patent number (with application number if different) and jurisdiction
- Title
- Assignee and inventors
- Priority date and issue date
- Expiration date
- Maintenance fee or in-force status
- Counts of independent and dependent claims
- Independent claims as issued, plus relevant amended claims from post-grant proceedings
- Related proceedings: inter partes reviews (IPRs), post-grant reviews (PGRs), reexaminations, litigation history, and Patent Trial and Appeal Board (PTAB) outcomes
- File wrapper highlights from the application's history: prosecution disclaimers, amendments that narrowed the claims, and statements about scope